# Choosing between `skills/list` and `skills/get` in an MCP host

Under SEP-2640 (Skills Extension, created 2026-04-23), a Model Context Protocol host has two ways to obtain a skill entry, the record that describes one Agent Skill.

**Which methods can I count on?** Look in the `extensions` field of the server's capabilities, negotiated per SEP-2133, for the key `io.modelcontextprotocol/skills`. Its presence obliges the server to implement both methods and to declare the `resources` capability too. Even this minimal form, with no optional features, carries those obligations:

```json
{
  "capabilities": {
    "extensions": {
      "io.modelcontextprotocol/skills": {}
    }
  }
}
```

**When does each one fit?** Use `skills/list` to see what a server offers, remembering that the listing may be empty or partial. Use `skills/get` when you already hold the URI of a particular `SKILL.md`.

**Do I need two parsers?** One is enough for the entry. The `skill` object returned by `skills/get` matches a listing entry in shape and meaning, with `uri`, `frontmatter` and `resources` governed by identical rules. In the SEP's example, each resource item has a `uri`, a `digest` beginning with `sha256:` and a `size`, and the result also includes `"resultType": "complete"`.

**Does the method matter for generated skills?** It does not. Dynamically generated content is marked `"resources": "dynamic"` in either response, so the parser has to accept that string in place of an array.

**Should I page through or cache the single result?** There is nothing to page, as `skills/get` returns one entry and no cursor. Caching hints are unsettled: `resources/read` results carry `ttlMs` and `cacheScope` from SEP-2549, but SEP-2640 leaves open whether `skills/get` results should.